A startup founder preparing a board presentation keeps framing AI as a way to type code faster. One board member asks whether leaders who have finished a large AI-built project see the benefit more broadly than that.

etoro's CEO Yoni Assia does. In Anthropic's case study of etoro, which in 2026 rebuilt its mobile app and built its Edge desktop platform largely with Claude, Assia described the rebuild as a beginning. He said: "Claude is changing more than how quickly we write code. It is changing how quickly we can learn, build and turn an idea into something real for our users." The founder can quote him as a leader who places the gain in three areas beyond writing code: learning, building, and getting an idea in front of users.